**Recommended `content` for a `wait` answer (Claude Messages API)**

The `content` of the `tool_result` that answers an async-tools `wait` call tells Claude how the wait ended. Anthropic recommends this wording, which the API doesn't check:

| The message with the answer | `content` |
| --- | --- |
| Has a late result, running or final | `A result arrived.` |
| Has none, and leaves a call running | `No news. The wait ended after {seconds} seconds.` |
| Has none, and leaves no call running | `No call is running.` |

`{seconds}` is the number of whole seconds that you held the call, or `0` if you didn't hold it.